**Q: Our inventory agent uses thinking and chains lots of tool calls on the Claude API. Which setting tells Claude roughly how much to aim for across the whole job, from the user's message to the final answer?**

Look at a task budget. The span you describe is one assistant turn: it continues through every user message that carries tool results and finishes when Claude delivers its full response. A task budget hands Claude a target for that entire turn.

People often reach for `max_tokens` here, but it works at a different scope. It limits one request at a time, and a tool loop may be made of many requests, so it leaves the turn as a whole unbounded. Think of `max_tokens` as the per-request limit and the task budget as the turn-level target.